**Measuring a finished subagent run (Python Agent SDK)**

After a subagent finishes, its result text is in `content`, and `agentId`, `agentType` and `prompt` identify what ran. Duration is in `totalDurationMs`; `totalToolUseCount` counts tool calls apart from SubagentHandback; `toolStats` aggregates activity (`readCount`, `searchCount`, `bashCount`, `editFileCount`, `linesAdded`, `linesRemoved`). Don't treat `totalTokens` or `usage` as run totals, since Claude Code fills both from the last API request alone. The starting model is `resolvedModel`, available from Claude Code v2.1.174, while `modelsUsed`, from v2.1.212, is set only after a mid-run model swap. In the Python Agent SDK, this is the `Agent` tool's `status: "completed"` output.